**Q: I'm building a Zoom Contact Center integration with Claude's Zoom plugin. Is there a list of which permission each API call needs, and how do I read those long strings?**

Yes. The Zoom plugin in Anthropic's `anthropics/knowledge-work-plugins` repository includes a granular OAuth scopes reference at `partner-built/zoom-plugin/skills/oauth/references/granular-scopes.md`. An OAuth scope is the permission string an app needs for an API call. The reference pairs endpoints with scopes in tables, including Contact Center tables for Inboxes, Logs, Messaging, Notes, Operating Hours and Queues.

Those scopes generally follow this pattern:

```
contact_center:<action>:<resource>:admin
```

The action is `read`, `write`, `update` or `delete`, and in one case `patch`. Creating an inbox, for example, is listed with `contact_center:write:inbox:admin`. A few entries depart from the pattern, such as `contact_center:update:note`.